Token rotation in Claude Platform Linked billing (beta) replaces both of a customer's OAuth tokens at once. Send the refresh before the current access token expires. The response holds a new `access_token` and a new `refresh_token`, and the latter replaces the refresh token that you sent. Store the new refresh token first and use the new access token only after that. The earlier access token stops working within a few minutes.